**I've got a pile of Claude API JSON in my logs. How can I recognize an organization invite in there?**

Check the `type` and `id` fields. In the example response of the Claude API's Get Invite endpoint (`GET /v1/organizations/invites/{invite_id}`, a beta organization endpoint), the top-level `type` is `"invite"` and the `id` starts with the prefix `invite_`:

```json
{
  "id": "invite_015gWxCN9Hfg2QhZwTK7Mdeu",
  "type": "invite"
}
```

This excerpt shows only two of the response's fields. Make sure you read the top-level `type`, because the nested `created_by` object in the same example has a separate `type` field whose value is `"user_actor"`.